Does the usage count already include tax? A developer who runs a sheet-music annotation tool on Claude Platform on AWS needs to know before giving the accountant a monthly figure.

It doesn't. Usage on this platform is metered in Claude Consumption Units (CCUs), each worth $0.01 USD, and that metering is pre-tax. A count of 12,000 CCUs represents $120 of fees with no tax inside it. Tax is handled by the marketplace that bills you: AWS Marketplace for Claude Platform on AWS, and Azure Marketplace for Claude in Microsoft Foundry.

The developer can report the CCU count divided by 100 as the pre-tax fee, label it that way, and point the accountant to AWS Marketplace for the tax side. Moving the tool to Foundry would change the marketplace but not the pre-tax metering.